**`$.ui.open` and terminal width (Claude Code mods)**

`$.ui.open` doesn't always show a Claude Code mod's pane right away, because the outcome depends on what caused the call. When something the user did caused it, such as running a command or pressing a button, the pane appears at any terminal width. When the mod acts by itself, such as from a timer or a `turn.start` hook, the terminal must be at least 144 columns wide. After the user has opened that pane once themselves, 110 columns is enough. The rule stops an unrequested pane from taking over a small screen.